**`oauth.revokeOnClear` in the MCP Inspector TUI**

`oauth.revokeOnClear` is a setting on a server entry that controls what happens remotely when you clear OAuth state in the MCP Inspector TUI, the Inspector's terminal interface. The **Clear OAuth State** action (`s` on the Auth tab) normally also revokes the grant at the authorization server, provided that this server advertises a revocation endpoint. Setting `oauth.revokeOnClear: false` on the entry skips the revocation step.